**Q: Our consolidated workbook has no `inventory` tab. I assume ncr-writeup just counts that as nothing in stock and moves on?**

It does not. The ncr-writeup skill in Anthropic's Claude for Manufacturing plugin normally places on-hand suspect parts for a nonconformance report (NCR) from the `inventory` tab, but it tells Claude explicitly not to treat an absent tab as zero on hand. Claude is instead to ask location by location, or to read the ERP or an inventory export. Each answer gathered that way is recorded as unverified until it is confirmed. The skill identifies this as the missing-data behavior set by the dataset contract, `shared/contracts/consolidated-dataset.md`.